`tool_choice` is a Claude API request parameter whose changes affect only message blocks in the prompt cache. Claude prompt caching stores a prefix in three levels (`tools`, `system`, `messages`), and a new `tool_choice` value leaves the first two valid while invalidating the third. It should not be confused with the tool definitions in the `tools` array: modifying a tool's name, description or parameters invalidates all three levels at once.